A perfect description of a business process is not required before documenting it. A user can explain how the process works today and leave the structuring to Claude, which the skill directs to do that work. This advice is labeled "Start messy" among the tips for `/process-doc`, the process documentation skill in the Operations plugin of Anthropic's anthropics/knowledge-work-plugins repository.